Every week a communications officer at a regional charity makes another flyer or deck, and every week he explains the same logo, typefaces and layout choices from scratch.

Claude Design, Anthropic's beta tool for visual work with Claude, can turn that recurring work into a design system, a reusable set of components and style choices. As Anthropic product designer Nate Parrott described it on July 24, 2026, you bring in brand files and assets such as logos, slide decks, screenshots and typography specs. They can arrive as raw uploads, design files, or a GitHub repo. Claude analyzes them and generates the system, and you can keep more than one. From then on Claude builds with your components, checks its output against the system, and corrects it before you see it, so each piece starts from the officer's choices instead of a blank slate.